# How to Handle Server Requests for Input with MCP Tasks

An MCP server that runs a `tools/call` asynchronously sometimes needs something from the client. SEP-2663, the Tasks Extension proposal (created 2026-04-27, Final; kept as a historical record, with the current specification authoritative), treats the need differently depending on when it arises.

## Before the task exists

A tool may require elicitation before it can create a task. That conversation uses multi round-trip requests (MRTR), in which the server replies with an `InputRequiredResult`. The server SHOULD finish every MRTR exchange synchronously and only then respond with the `CreateTaskResult` that hands over the task.

## While the task runs

1. Read the task state. `tasks/get` responses and `notifications/tasks` notifications both use `DetailedTask`, the union `WorkingTask | InputRequiredTask | CompletedTask | FailedTask | CancelledTask`.
2. Check for the status `input_required`, which means that the task cannot move forward without client input. The matching shape is:

```ts
export interface InputRequiredTask extends Task {
  status: "input_required";
  inputRequests: InputRequests;
}
```

3. Inspect `inputRequests`, which the client MUST do. The field holds the outstanding server-to-client requests that need to be fulfilled during execution.
4. Keep track of the keys. They are arbitrary identifiers whose job is to pair each request with its response.
5. Send the answers. The client SHOULD put them in the `inputResponses` field of subsequent `tasks/update` requests.
6. Resume reading the state. A `WorkingTask` or `CancelledTask` brings no extra payload, a `CompletedTask` inlines `result`, and a `FailedTask` inlines `error`.